Every night, an e-commerce catalog team sends thousands of product records to Claude as a batch prediction job on Google Cloud's Agent Platform to generate tags. During the day, a storefront chatbot calls Claude live. The team expects that once encrypted copies start landing in its Cloud Storage buckets, both workloads will show up there.

That expectation fails for the nightly job. Enterprise Frontier Safeguards (EFS), the beta feature that stores those encrypted copies in the customer's project, does not cover batch prediction. The chatbot is not covered automatically either: on Agent Platform, EFS covers only the endpoints and models that the setup guide lists. That guide comes from the Anthropic account team, so the team should request it and compare the chatbot's endpoint and model against the list before counting on coverage.